Mid-conversation system messages are a model-gated feature of the Claude API, which means that support depends on the model named in the request. The feature lets an operator append a `{"role": "system", ...}` entry to `messages` during a conversation. Sending such an entry to a model without support produces a 400 error whose message is `role 'system' is not supported on this model`.